An aquarium-supply shop runs a restocking agent that installs an npm library and calls one distributor's API. The developer opened the whole internet to it because installs seemed to need that.

They don't. A Claude Managed Agents (beta) cloud environment, the configuration of the agent's sandbox, has a `networking` setting, and `limited` mode with an explicit host list is the way to cut network risk:

```json
{
  "type": "limited",
  "allowed_hosts": ["api.example.com"],
  "allow_package_managers": true
}
```

This value opens `api.example.com`, standing in for the distributor, plus the package manager hosts, a list of public registries and code hosts that Anthropic maintains. Access is granted by host, not by operation, so the sandbox can also upload to hosts such as `github.com`. The `unrestricted` mode is only for agents that must reach sites nobody can list in advance, and this shop knows its one supplier.